**(`toolset_name`, `name`) as a routing key**

The pair (`toolset_name`, `name`) is the safe dispatch key for `tool_use` blocks when a Claude API request includes the browser use tool (`browser_toolset_20260801`). A custom tool in the same request may share a name with a browser member tool, so `name` by itself can be ambiguous. A Python loop can check the toolset first and look at the member name afterward:

```python
for block in response.content:
    if block.type != "tool_use" or block.toolset_name != "browser":
        continue
    print(block.name, block.input)
```

Only browser member calls get past the check.